**Q: What's in `form_structure.json`, the file the anthropics/skills pdf skill generates?**

It holds the extracted structure of a PDF that lacks fillable fields, and this command creates it:

```
python scripts/extract_form_structure.py <input.pdf> form_structure.json
```

The JSON has four parts. `labels` lists every text element with exact coordinates (x0, top, x1, bottom in PDF points). `lines` holds the horizontal lines that define row boundaries. `checkboxes` records small square rectangles that are checkboxes, with their center coordinates. `row_boundaries` gives the top and bottom positions of rows, calculated from the horizontal lines.